**Q: Am I right that the validator in the instrument-data-to-allotrope skill won't reject a file just because it has a unit Allotrope added recently?**

Yes, unless `--strict` mode is on. The skill, in the bio-research plugin of Anthropic's anthropics/knowledge-work-plugins repository, uses soft validation: unknown techniques, units or sample roles generate warnings rather than errors. Its rules are based on the Allotrope Simple Model (ASM) specification of December 2024, taken from https://gitlab.com/allotrope-public/asm, and were last updated on 2026-01-07. The soft approach exists for forward compatibility. If Allotrope adds new values after December 2024, the `validate_asm.py` script flags them for manual verification instead of blocking them. Passing `--strict` treats those warnings as errors.